**Q: Is there something in the Claude marketplace for looking up Microsoft's docs while I'm coding?**

Yes. The Microsoft Learn plugin is listed in the Claude marketplace at claude.com/marketplace/plugins/microsoft-learn, and the listing has an "Add to Claude" button for adding it. Its tagline states the purpose: "Search trusted Microsoft docs to power your development." The plugin is meant for development work in which you need to consult Microsoft's documentation. The listing describes the Microsoft Learn MCP Server, which draws its information directly from Microsoft's official documentation and can search the docs, fetch a complete article and search code samples.